**Test plan ticket: trial Claude Fable 5.2 on two agents that use Claude Fable 5.1**

**Scope.** One coding agent and one research agent. Each gets its own result, because Anthropic's measurements of this upgrade went in opposite directions.

**Prerequisite.** Review the data retention requirements of Claude Fable 5.2 before any trial run.

**Prior evidence, coding.** Anthropic counted the 463 of 478 SWE-bench Pro subset problems whose reference solutions also pass with no network access. Fable 5.1 at its default effort solved 92.4% for $1.17 USD per solved task. Fable 5.2 at `high`, its default on the Messages API, solved 96.3% for $1.39 USD, which is more tasks at a higher cost each. At `low`, Fable 5.2 solved 94.6% for $0.39 USD, still ahead of Fable 5.1's default at about a third of its cost.

**Prior evidence, research.** On the 44 DeepResearch Bench II tasks scored for every model, Fable 5.2 was 20% to 61% cheaper than Fable 5.1 at each effort level and 4.7 to 7.0 points lower in score.

**Runs.**

1. Fable 5.1 at its current setting, as the baseline.
2. Fable 5.2 at `high`.
3. Fable 5.2 at `low`, to test whether it can finish with less work and still beat the baseline.

**Metric.** Cost per completed task on our own traffic: total spend, including failed attempts, divided by tasks completed. Per-token prices are not the deciding number.

**Expected outcomes to watch.** The coding agent may gain score at `high` while costing more per solved task, or gain score and save money at `low`. The research agent may get cheaper and lose points, so its owner sets the acceptable score drop before the runs begin.